An instructor updating a teaching notebook finds a model name with a long date on the end and wonders what should replace it before she contributes the notebook. The CLAUDE.md of Claude Cookbooks (anthropics/claude-cookbooks) says to use current Claude models and lists their IDs:

- Opus: `claude-opus-5-5`
- Sonnet: `claude-sonnet-5-5`
- Fable: `claude-fable-5-1`
- Haiku: `claude-haiku-5-5`

These are non-dated aliases, meaning IDs with no date suffix. The rule is to always use the non-dated alias and never a dated model ID such as `claude-sonnet-4-5-20250929`. If her notebook holds that string, the listed Sonnet ID is `claude-sonnet-5-5`.

For the latest versions, the file points to platform.claude.com/docs, so she checks there too. Bedrock model IDs are treated separately because they follow a different format. The repository also has a `/model-check` slash command that validates Claude model references.